**Where do I start with the Claude Code Migration Kit? Is there anything I can run right away?**

The prompt `prompts/01-dependency-map.md` in the GitHub repository anthropics/code-migration-kit-with-claude-code is Step 1 of a migration. It lists no prerequisites and can start immediately. Its job is to have Claude build the dependency map, which is the file that orders all the migration work and is written for the agents that will read it. Two later artifacts draw on that map: the work manifest and the package map in the rulebook. The kit is reference code that accompanies an Anthropic blog post on large-scale code migrations, and it is not actively maintained.